A car dealership group's policy sheet labels each internal plugin "must have", "on by default", "opt in" or "off", and a developer has to turn those labels into real access rules. Installation settings in the Plugins API for Claude Enterprise match them one to one for organization-owned plugins. From most to least permissive:

| Label | Value | What members see |
| --- | --- | --- |
| Must have | `required` | Installed, cannot be removed |
| On by default | `auto_install` | Installed, can be removed |
| Opt in | `available` | Can be installed on request |
| Off | `not_available` | Hidden |

The value travels in fields named `installation_preference`. The plugin object uses `organization_installation_preference`, and the marketplace object (a marketplace is a container of plugins) uses `default_installation_preference`. She applies a value for the whole organization or one group with `POST /v1/organizations/plugins/{plugin_id}/installation_settings/{target}`, which accepts the `write:plugins` scope.